**We plan to promise customers that a Claude Managed Agents run never costs more than its session budget. Async tools will be on. Can I put that in writing?**

Don't make that promise. In a Claude Managed Agents (beta) session with async tools, where the agent keeps working while its tool calls run, work that is already open can continue after the session reaches its cap. The session's list cost can therefore finish higher than the budget.

The budget still limits cost: the server checks it before each model request and when one of the agent's scripts makes a call. Describe it to customers as a limit that open work can pass. Set it in the request that creates the session, because you can't add one later.